**I set `max_content_tokens` on Claude's web fetch tool, so I assumed every fetch, PDFs included, would stay at exactly that number or below. Why doesn't it?**

Two properties of the parameter break that assumption. First, the limit is approximate. The tool truncates fetched content that runs past it, but the input tokens actually used can differ from your number by a small amount, so don't treat it as an exact count.

Second, `max_content_tokens` governs text content only. Binary content such as a PDF isn't subject to it, so setting the parameter won't shorten a fetched PDF. Use it to control long text pages fetched through the Claude API, and don't rely on it for PDF documents.